**Q: Dashboard filtered on `claude-code-desktop` went empty. Code sessions are still running in Claude Desktop. Cause?**

Check whether `otlpResourceAttributes` sets a `service.name`. In Claude Desktop v6.28899.2 (2026-11-19), for third-party deployments, a `service.name` set there began to replace `claude-code-desktop` in what Code sessions send to your collector. Dashboards that filtered on the old name stopped matching, so a filter for Code sessions needs the name that you configured.

The replacement applied to Code sessions only. Cowork and Chat still sent `cowork`, so filters on that name weren't affected by the change.